A ticketing marketplace is rebuilding the Anthropic service account that its automation uses. To avoid a gap, the developer has set `create_before_destroy` on the `anthropic_service_account` resource and forced a replacement. The apply fails while creating the new account.

In the Anthropic Terraform provider, this is a name clash. In a forced replacement (one made through `-replace`, `replace_triggered_by`, or a tainted resource) with `create_before_destroy`, Terraform creates the new account before it archives the old one. Two service accounts that aren't archived can't share a name, and the old account still holds it at that moment.

The fix is to give the new account a different `name` in the same apply that replaces the old one. Service accounts also have `deletion_protection`, on by default, so the developer turns that off in an earlier apply.